Code Mode, an experimental opt-in in Claude Code, changes how Claude issues tool calls. With the mode on, Claude writes JavaScript that makes several tool calls in one step. With it off, which is the default, Claude requests tool calls such as Bash, Read, or Edit directly and reads each result before deciding what to do next. Anthropic introduced the mode on November 12, 2026, for Claude Opus 5.5, Claude Sonnet 5.5, Claude Haiku 5.5, and Claude Fable 5.2.